**Q: New to this. If Claude searches the web for something so obscure that nothing turns up, does the API flag it as a problem?**

No. The web search tool treats a search with zero matches as a success, and the `web_search_tool_result` block arrives with an empty `content` list. A real failure has another shape: `content` becomes a single object of type `web_search_tool_result_error` with an `error_code`. Both arrive in a 200 response, so tell them apart by shape. In this Python example, `block` is a parsed `web_search_tool_result` from a Messages API response:

```python
content = block["content"]
if isinstance(content, dict):
    print("search failed:", content["error_code"])
elif not content:
    print("search worked, no matches")
```